A librarian preparing a beginners' class on AI tools drafts a slide saying that when Claude looks things up online, it returns only text, links and pictures. The slide leaves something out. With web search, the feature that lets Claude search the internet for current information, Claude can also display interactive content in search results, in addition to images.

To demonstrate searching, she picks a supported model such as Opus 4.7, clicks the "+" button in the lower left corner of the chat window, and selects "Web search." In the new Claude experience there is no toggle, and Claude searches the web when it helps. If the library uses a Team or Enterprise plan account, an Owner or Primary Owner must first enable web search for the workspace in Organization settings > Capabilities.